`anthropic_beta_external_storage` defines a storage bucket in an organization's own cloud account, but in the Anthropic Terraform provider a further step puts that storage to use. The storage has to be attached to a workspace, which is done with `inference_data_privacy` on the `anthropic_beta_workspace` resource. Anthropic writes inference data to the bucket from each workspace attached in this way.